An account executive says a client opened his proposal, a Claude artifact, from a link. His teammate is confused, because her own links do not work for outsiders and she was told that outside sharing is switched off for the whole company.

Both can be true. While the organization-wide external sharing setting is off, an organization admin can allow one artifact to be shared outside the organization by link. The Compliance API records that exception in its activity feed:

```
GET /v1/compliance/activities?activity_types[]=claude_artifact_external_sharing_permission_updated
```

The activity `claude_artifact_external_sharing_permission_updated` covers both directions: an admin granting the permission for a single artifact, and an admin revoking it. Seeing the type alone does not mean the permission is currently in place. The teammate would need an organization admin to allow her artifact in the same way.